**Naming a session's billing group behind a Claude apps gateway**

When a Claude apps gateway sets `admin.billing_group_tag`, a Claude Code session can say which billing group it belongs to. Release 2.1.327 of Claude Code added this ability for gateways configured that way. The billing group's name is given through a setting called `attributionProject`.

```
admin.billing_group_tag   (set by the gateway)
attributionProject        (Claude Code setting)
```